`reuse` is a field in the reply from your `oauth_exchange` assertion callback, the HTTP endpoint that a self-hosted Claude Managed Agents server calls to get short-lived model gateway tokens. The callback answers with status `200` and this body:

```json
{ "assertion": "<signed JWT>", "reuse": "session" }
```

The field says which sessions can use the token. `session` is the default and limits the token to the session in the request, which suits a token that names one user. `deployment` lets sessions share the token, so return it only when the token names your organization and no person.